**`anthropic-ratelimit-requests-remaining` and `anthropic-ratelimit-tokens-reset` in PHP**

`anthropic-ratelimit-requests-remaining` and `anthropic-ratelimit-tokens-reset` are rate-limit headers on Claude API responses. The Claude API PHP SDK exposes them on the HTTP response that `->raw` returns, where `getHeaderLine()` reads each one by name. When a request ends in an error, the headers are found on the exception, in `$e->response`.

```php
$response = $client->messages->raw->create([
    'model' => 'claude-opus-5-6',
    'maxTokens' => 1024,
    'messages' => [['role' => 'user', 'content' => 'Hello']],
]);

echo $response->getHeaderLine('anthropic-ratelimit-requests-remaining'), "\n";
echo $response->getHeaderLine('anthropic-ratelimit-tokens-reset'), "\n";
```